**Do Managed Agents transcripts go away when the session ends?**

*New to Claude Managed Agents. I assumed a session's transcript gets discarded once the agent finishes, like a throwaway request. Is that how it works, and does ZDR apply?*

No, a transcript isn't discarded automatically. In Claude Managed Agents (beta, header `managed-agents-2026-04-01`), a session is a stateful resource, and its transcript persists until you delete it. If you want one gone, deleting it is your step to take.

On zero data retention (ZDR): Claude Managed Agents is not eligible. There is a single exception, and it has two conditions that must both hold. The deployment has to be self-hosted Managed Agents, and it has to be under Legacy ZDR. Self-hosting without Legacy ZDR doesn't meet that exception.